**Q: My Managed Agents session went idle. Can the Ruby SDK tell me whether that was a refusal?**

Yes, from version 1.75.0 (2026-09-30). That release of the Anthropic Ruby SDK added a refusal stop reason to Managed Agents session idle events, along with a `stop_details` field on those events. When handling an idle event, check its stop reason for a refusal and look at `stop_details`.

Session errors were extended in 1.75.0 as well: repository error types were added to Managed Agents session errors. Upgrading to 1.75.0 or later gives your event handler both the refusal information on idle events and the repository error types.